**Q: I keep sales paperwork in PandaDoc. Is there anything that lets me handle it from Claude instead of switching apps?**

Yes. The Claude marketplace lists a PandaDoc plugin at claude.com/marketplace/plugins/pandadoc. According to that listing, the plugin lets you create proposals, quotes, contracts and NDAs, send them out for e-signature (also called eSign), and track who has signed, all from your AI assistant. That covers three stages of a document's life: drafting it, getting it to the people who need to sign, and following their progress afterward. The listing page has an "Add to Claude" button.